**Breaking a slow agent turn into steps**

Suppose a Claude Managed Agents turn takes longer than expected and you want to know where the time went. Its OpenTelemetry trace lays the steps out separately: each model request (`anthropic.model_request`), each outcome evaluation, each tool that the API executed (for example `anthropic.tool_use bash`), and possibly a nested turn from another thread. Not every API-run tool is guaranteed a span there, as the tool span reference names exceptions. The parent that holds all of these steps is the `anthropic.session.turn` span.